Some devices cannot display many participant videos simultaneously, so an app built on the Zoom Video SDK for Web should ask the device first. For a device without multiple-video support, the Zoom plugin for Claude's video-rendering guide proposes considering active speaker mode, since that device is limited to fewer simultaneous videos. The yes-or-no check is `stream.isSupportMultipleVideos()`, and the upper count of renderable videos comes from `stream.getMaxRenderableVideos()`.

```javascript
if (stream.isSupportMultipleVideos()) {
  // Can render multiple participant videos
} else {
  // Limited to fewer simultaneous videos
  // Consider using active speaker mode
}
```